The pre-flight checklist of anthropics/claude-code-playground, `_template/PREFLIGHT.md`, requires the Dependencies table in an entry's README (laid out in `_template/README.md`) to be filled in for every runtime and build dependency, or to say "None". Every license in the table has to be permissive: MIT, Apache-2.0, BSD, ISC or similar. Anything else, such as GPL, AGPL, non-commercial, custom terms or an unclear license, is flagged in the pull request for review.